A $40.00 spend cap on a Claude Managed Agents session is written as `"4000"`, a $25.00 cap as `"2500"`, and a $5 cap as `"500"`. To convert, express the dollar figure in cents and put that whole number in a JSON string. The string goes in the `amount` field of `max_list_cost`, inside the session's `budget` object, under the `managed-agents-2026-04-01` beta.

```json
"max_list_cost": { "amount": "2500", "currency": "USD" }
```